**Global entry points shouldn't be an MCP App's only way in**

A global entry point is a mark on a connector tool that lets people open an MCP App from the Artifacts page in Claude without asking for it. Not every organization necessarily has access to entry points. For that reason, a developer should keep the app working without one. Where entry points aren't available, people open the app by asking Claude for it in a conversation, so that route needs to keep functioning.